**Shutting off one use case when a Claude API key leaks**

Suppose that the key used for testing is compromised. A team would want to turn off testing access quickly and contain the harm to that single use case. The same team may also want to know which part of its Claude API usage comes from development, which from testing and which from production. One practice serves both goals: issuing a different Claude API key for each of those environments, if that is possible.